The protocol you choose for Claude Code's OpenTelemetry export decides how it can authenticate. With `grpc`, headers come solely from the static variables: `OTEL_EXPORTER_OTLP_HEADERS` or one of its per-signal variants. With `http/protobuf` or `http/json`, a script can produce the headers instead, which suits an enterprise setup whose tokens need refreshing. That option is called dynamic headers and is configured through the `otelHeadersHelper` settings key. A helper script therefore contributes no headers to a `grpc` export.